A TypeScript developer building a transcript reader for a university's staff writes a strict switch statement that throws on any value it hasn't seen. She also hides messages that begin with bracketed text, assuming they are noise.

The Compliance API's local session transcripts (Claude Enterprise, sessions on users' machines) describe each message's capture in `provenance`. It is `null` for verified content captured by the Claude API, the common case. Otherwise it is an object whose `type` is `content_unavailable`, `client_asserted` or `synthetic_marker`.

Two changes follow. The switch needs a default branch, because clients should tolerate unrecognized `provenance` types and reasons. The hidden rows should return, labeled as present but unavailable or unverified rather than missing. Marker and client-asserted messages start with a bracketed explanatory `text` block flagged `truncated: true`, such as `[system prompt content not shown]`.